# Design note: dividing MCP tunnel duties on a platform team

This note assigns responsibilities for an MCP tunnel on Claude Platform, which routes traffic to MCP servers running in a private network without hosting them. The feature is in research preview, so the team must request access at `https://claude.com/form/mcp-tunnels` before any of this work can start.

**Cluster engineers own the tunnel stack.** The tunnel stack is the software that runs inside the network and dials in with the tunnel token. On Kubernetes, it is installed from the Helm chart that Anthropic provides. Docker Compose is the alternative for a single host.

**Admins own changes in the Claude Console.** Creating a tunnel, rotating its token, managing its certificates, and archiving it all require the organization's admin role. Engineers with the developer role can open the **MCP tunnels** page and read tunnel details, but they cannot change anything there. A retirement request from a cluster engineer who holds only the developer role therefore has to be carried out by an admin.

**Requests name the workspace.** Tunnels are workspace-scoped. An admin who opens `platform.claude.com/workspaces/default/resources/mcp-tunnels` to archive one has to set the workspace picker in the sidebar to the workspace holding that tunnel. The team's request template asks for the workspace, the tunnel name, and the assigned domain, which has the form `abcd1234.tunnel.anthropic.com`.

**Archive requests state that the retirement is final.** An archive cannot be reversed. The template includes the question "Will this tunnel ever be needed again?", and the admin proceeds only when the answer is no. A request that describes a temporary pause goes back to its author, because archiving would end the tunnel permanently.